**Q: Our CI job runs Claude Code with the company's Claude Console API key. It's the same company, so why don't our server-managed settings show up?**

Claude Code delivers server-managed settings only to accounts inside the managed organization, and a session using a Claude Console API key counts as outside it. That key belongs to the Console organization where it was created, which is separate from your claude.ai Team or Enterprise organization. The same holds for any user who authenticates with a different organization.

For the CI job, either deploy a managed settings file to its machine, or generate a token with `claude setup-token`, authorize it for your Team or Enterprise organization, and set `CLAUDE_CODE_OAUTH_TOKEN`. Remove credentials that take precedence, such as `ANTHROPIC_API_KEY`. The token option doesn't work with `--bare`.